**Report with chat and session tags: a worked total**

A Usage and Cost Analytics API report with chat and session tags adds tagged work outside claude.ai projects to the project cost for the same value. Suppose a project has `cost_code` set to `CC-4410` and costs $200 USD, while a chat outside the project has that same tag and costs $50 USD. This report gives `CC-4410` a total of $250 USD. A report by project tag gives it $200 USD and lists the rest with no value. Including chat and session tags is in beta for eligible Claude Enterprise organizations.